A freelance translator wants Claude to pull Indonesian stock data and asks a friend what she must have ready before she starts. For the Invezgo connector, the Claude marketplace listing sets out two points. Sign-in is done with OAuth. An Invezgo account is also required, and it must carry an active plan at one of four levels: ADVANCE, PRIME, MAX or ELITE. An account whose plan has lapsed, or that is on none of those four, does not meet the stated requirement. Her practical steps are to confirm that her Invezgo plan is one of the four and is active, choose "Add to Claude" on the marketplace page, and complete the OAuth sign-in. The connector then gives Claude read-only access to Indonesia Stock Exchange data and to her Invezgo portfolio and watchlist.